Getting Zoom to deliver events over a WebSocket depends on settings at both ends. On the Zoom side, the event subscription has WebSockets as its delivery type, with the needed event types both selected and saved. On the client side, the URL is exactly the one given in the subscription config, and the access token is attached in the way the protocol or headers call for. These checks appear as "Confirm Subscription Configuration" and "Confirm Connection URL and Auth" in the WebSockets runbook of the partner-built Zoom plugin for Claude.